Retrying after a short delay is the right reaction when the beta Access Transparency log cannot yet prove an event whose index you read from the Activity Feed, because a checkpoint (signed commitment to the log) covering it is published soon. The same patience may never pay off for a position the feed did not serve, since coverage is not promised there. The Compliance API's `GET /v1/compliance/transparency_log/inclusion` does not distinguish the two situations: both come back as `404`.